The `.type` field of `Anthropic::Errors::APIStatusError`, an error class in the Anthropic Ruby SDK, classifies a failed Claude API request in a form that code can compare. Its value is a Ruby Symbol, for example `:rate_limit_error` or `:overloaded_error`, and other values exist. Rescue the error class around the call, then read the field from the exception.

```ruby
begin
  client.messages.create(
    model: :"claude-opus-5-6",
    max_tokens: 16000,
    messages: [{ role: "user", content: "Draft a release announcement" }]
  )
rescue Anthropic::Errors::APIStatusError => e
  puts e.type
end
```